The executor-advisor pairing table of the Messages API advisor tool (`advisor_20260301`) lists which working model, the executor, may consult which advisor model. Claude Managed Agents (beta) mirrors that table when it validates an agent and its advisor. The agent's own model corresponds to the executor, and the `model` set in the `advisor` member of the `multiagent` block corresponds to the advisor. A pairing that is invalid is rejected with a 400 when the agent is saved.